**MCP protocol version 2025-11-25 in the Java weather server**

MCP protocol version 2025-11-25 is the revision of the Model Context Protocol that the Java weather server from the "Build an MCP server" tutorial speaks. The latest stable release of the MCP Java SDK supports this version, and the Spring AI-based server follows it. Compatibility depends on the client, meaning the program that connects to the server. A client that also supports 2025-11-25 can connect. A client whose only supported protocol version is 2026-07-28 cannot connect to this Java server.